Before a holiday sale, the engineer behind an online shop's product-question assistant does capacity planning. The limits he plans against are numbers someone pasted into a wiki months ago, and he doubts that they are still right for either the company or his team's workspace.

The Rate Limits API on Claude Platform provides endpoints that report rate limits. There are report endpoints for the organization and for workspaces, and they come with filters.

His planning script can request the organization's report for the company-wide picture and a workspace report for the assistant's own workspace, using filters to narrow the results. That replaces the wiki page with figures retrieved from the platform. The endpoints and filters are described at `https://platform.claude.com/docs/en/manage-claude/rate-limits-api.md`.